**Deciding between SKILL.md and a references file**

To leave detailed information discoverable without letting it hog Claude's context window, a skill author gives each piece of information one home. Schemas, examples and detailed reference material go into files under `references/`, with an exception for content that is truly core to the skill. Essential procedural instructions and workflow guidance stay in SKILL.md, which remains lean as a result. The skill-creator guide in the plugin-dev plugin for Claude Code states this under the label "Avoid duplication".